**Q: Our build servers run CentOS, and the Ubuntu package names for the Zoom Meeting SDK don't carry over. What are the core CentOS packages?**

A CentOS 8/9 list appears in the Meeting SDK Linux reference of the partner-built Zoom plugin for Claude, in anthropics/knowledge-work-plugins. The build essentials are cmake, gcc and gcc-c++. The XCB libraries are libxcb-devel, xcb-util-devel, xcb-util-image and xcb-util-keysyms. For OpenGL/Mesa, marked "for runtime", it installs mesa-libGL, mesa-libGL-devel and mesa-dri-drivers.

```bash
sudo yum install cmake gcc gcc-c++

sudo yum install \
    libxcb-devel \
    xcb-util-devel \
    xcb-util-image \
    xcb-util-keysyms

sudo yum install \
    mesa-libGL \
    mesa-libGL-devel \
    mesa-dri-drivers
```

On CentOS 9, the reference also enables the crb repository and installs epel-release and epel-next-release before the XCB step.